`async_tools` is optional when you create a Claude Managed Agents session, and its default is `{"type": "disabled"}`. Leaving the field out therefore produces a session without async tools, in which the agent waits for tool results before doing anything else. An explicit `null` is not treated as the default: the API answers it with a 400 error. This Python call omits the field and gets the disabled setting:

```python
session = client.beta.sessions.create(
    agent=AGENT_ID,
    environment_id=ENVIRONMENT_ID,
)
```